**Policy keys that make Claude Desktop sign in with Claude Console**

Ingrid manages Macs and Windows PCs for a software vendor. Leadership wants the Claude app to accept Console logins only, and some laptops haven't updated in months.

The approach is a third-party (3P) deployment with Claude Console sign-in. For Claude Desktop v4.16336.0 or later, she sets these keys in the Claude Desktop policy:

- `inferenceProvider` to `anthropic`
- `deploymentMode` to `3p`
- `disableDeploymentModeChooser` to `true`, for as long as any device runs an earlier version, since those versions ignore `deploymentMode`

On Windows the policy goes in `HKLM`, and on macOS it is deployed as a machine profile. Claude Code's `forceLoginMethod` can remain `"console"`. Before pushing anything, Ingrid reviews which features a 3P deployment offers and how her Claude Code settings apply under it. The change takes effect at the app's next launch.